Payloads from a tax-preparation tutor have grown heavy, mostly with Claude's past reasoning, and the team asks which parts may be left off when the history is resent to the Claude API.

Preserved thinking, which verifies each replayed `thinking` block against the conversation that preceded it, allows three ways to omit those blocks:

1. Remove them from the start of the history, oldest first.
2. Remove them from the end.
3. Remove all of them.

In every case the blocks that stay must form an unbroken run of the original sequence. With blocks one through eight, keeping four through eight qualifies, while keeping one, two and six does not.

One exception matters when the tutor calls its deduction calculator: an assistant turn whose `tool_use` still awaits its `tool_result` should keep its thinking.